**Briefing for a teammate: leaving Claude Code to work without you**

You asked what happens when Claude Code runs in auto mode or in the background while you are elsewhere. Versions 2.1.221 and 2.1.222, both from August 4, 2026, changed much of the answer.

In auto mode a permission classifier judges what Claude wants to do. Version 2.1.222 put `SendMessage` under it, so a message bound for another agent session was evaluated before it went out.

You may come back and switch permission modes at an awkward moment, while a check is still pending. Version 2.1.221 made that case reliably prompt you instead of applying the stale result. It also cut prompt-cache costs for these checks, because decisions began sharing the cached conversation prefix.

Background sessions got a defined git routine in 2.1.221:

- They commit and push so the work is preserved.
- They follow whatever git instructions your CLAUDE.md contains.
- They open a draft PR only if the task calls for one.
- They always finish by telling you where the work lives.

Put any git rules you care about in CLAUDE.md before starting one, and don't read a missing PR as missing work.

If a task uses Claude in Chrome, expect fewer stray tabs. The 2.1.221 release had it close the browser tabs it opened once they were no longer needed.